Claude Opus 4.8 can be prompted to propose design options before building. This breaks its default cream-and-serif style, gives users control, and produces meaningfully different directions across runs. Use it if you previously relied on `temperature` for design variety. An example prompt:

```text
Before building, propose 4 distinct visual directions tailored to this brief (each as: bg hex / accent hex / typeface — one-line rationale). Ask the user to pick one, then implement only that direction.
```